**Q: New to this API. To put Claude Code managed settings into group mode, do I just send `"mode": "rbac_groups"`?**

Almost, but `mode` is an object with a `type` field, not a bare string. The Update Claude Code Managed Settings Configuration endpoint (`POST /v1/organizations/claude_code/managed_settings/configuration`) accepts two forms, `{"type": "organization"}` and `{"type": "rbac_groups"}`. For RBAC (role-based access control) Group mode, the body is:

```json
{
  "mode": {"type": "rbac_groups"}
}
```

The parameter is optional, so leave it out when you only want to change the group order. After a switch to `rbac_groups`, members in no listed group get the default settings, or none if no default is set. This API is in beta for Claude Enterprise organizations only and needs the header `anthropic-beta: ce-claude-code-managed-settings-2026-10-06`.